**Comparison: joining a meeting and starting one as host (Zoom Meeting SDK in Unreal)**

The partner-built Zoom plugin for Claude, in the anthropics/knowledge-work-plugins repository, documents the environment variables for a Zoom Meeting SDK integration in Unreal. Three of them show how an attendee's join differs from a host's start.

| Variable | Purpose | Joining as attendee | Starting as host | Origin of the value |
| --- | --- | --- | --- | --- |
| `ZOOM_MEETING_NUMBER` | Meeting identifier | Needed | Needed | Zoom invite, web portal or Meetings API |
| `ZOOM_ROLE` | Signature role | Required, `0` | Required, `1` | App business logic |
| `ZOOM_ZAK` | Host authorization token | Not listed as needed | Needed | Zoom REST API token flow |

The meeting number is common to both cases. Its requirement is given as "Join/start", so the identifier must be supplied whether the app enters a meeting or begins one.

`ZOOM_ROLE` is also needed in both cases, but its value changes. It sets the signature role, with `0` standing for attendee and `1` for host. The value is not looked up in Zoom; the app's own business logic decides it.

Only the host start calls for `ZOOM_ZAK`. This host authorization token is marked "Host start" and is obtained through the Zoom REST API token flow.

The same Unreal reference advises that signing logic stay outside the Unreal client, that local config values be regarded as development-only, and that developers avoid committing secrets.